**Q: How does Heidi use its design system with Claude Code, and is product work held to the same standard as everything else?**

Dr. Thomas Kelly, co-founder and CEO of Heidi, addressed both points in "The Claude Code guide for startups" (August 20, 2026). He said anyone on the team can draft product components, marketing collateral or deck material from Claude Code, using Heidi's design system as reference. Product work faces a stricter standard: "AI that touches the product must clear a much higher bar, which Claude Code helps us meet with more precision," Kelly said. The guide quotes him in its discussion of skills, the reusable instruction files that encode a team's standards and context.